**When a local review in Claude Code isn't enough**

Some changes call for findings that were reproduced and verified independently before being reported, so that real bugs stand out instead of style suggestions. They may also benefit from more reviewer agents working in parallel, which can turn up issues that Claude Code's local `/code-review` misses. If you want both while keeping the terminal open for other tasks, the review has to run off your machine. Ultrareview provides all three: it runs entirely in a cloud sandbox, starts with `/code-review ultra`, and is a research preview.